**We proved `example.com` for Sign in with Claude. Do I need a separate proof for `auth.example.com`, and will I have to redo this periodically?**

No on both counts. For Sign in with Claude OAuth apps (beta), proving a domain means adding the DNS TXT record that the Claude Console gives you and clicking **Check** until the domain reads **Proven**. A proven domain covers itself along with its subdomains, so proof of `example.com` already includes `auth.example.com`. It also stays proven, so there is no repeat proof to plan for. If you have a first proof ahead of you for some other domain, allow time, since a DNS change can take up to 48 hours to take effect.